A federation rule with `oauth_scope: org:admin` is what lets CI or other automation manage Workload Identity Federation (WIF) through the Claude Admin API. Its target must be a service account whose `organization_role` is `admin`. A person creates this rule in the Claude Console, once for each organization, because automation cannot bootstrap organization-admin access for itself. After that, the trusted workload can manage federation issuers and every workspace-scoped federation rule through the API.